Someone who wants to create, edit and manage presentation decks with Claude can find a plugin for that purpose in the Claude marketplace. The way to add it is the button labelled "Add to Claude" on its listing page, whose address is claude.com/marketplace/plugins/zoho-show. That plugin is called Zoho Show.